"Submitted" is defined broadly in the Anthropic SDK for Rust's Individual Contributor License Agreement v2.2. It means any electronic, verbal or written communication sent to Anthropic, PBC or its representatives. That includes, without being limited to, mailing lists, source code control systems and issue tracking systems managed by or on behalf of the company for discussing and improving the Work, meaning the products it owns or manages. Communication that the Contributor conspicuously marks or otherwise designates in writing as "Not a Contribution" is excluded.